The Batches API (Message Batches API) and the Messages API keep their rate limits separate. Batch usage has no effect on Messages API limits. Batches are instead governed by two limits of their own: one on HTTP requests to the Message Batches API, and one on how many requests are in need of processing.